Dmitri's restaurant booking function takes a date that must be present and a note that may be missing. He wonders how Claude is supposed to learn which arguments exist and which are mandatory.

The answer in the Claude Messages API is the `input_schema` field, which every custom tool (a tool that you define yourself in the `tools` array) must have. It is a JSON Schema object, draft 2020-12, that defines the shape of the `input` that the tool accepts and that the model produces in `tool_use` blocks. Its `type` is `"object"`. Both `properties` and `required`, an array of strings, are optional.

```json
{
  "name": "book_table",
  "input_schema": {
    "type": "object",
    "properties": {
      "date": { "type": "string" },
      "note": { "type": "string" }
    },
    "required": ["date"]
  }
}
```

Dmitri lists both arguments under `properties` and names only `date` in `required`.